Whether a key already protects Claude data is the question to answer before swapping out the policy on an AWS KMS key. If it does, the three standard statements of the Claude customer-managed encryption keys (CMEK) policy aren't enough, and one more statement has to be added. Replacing the key policy is also the route for reusing a key that is already in AWS KMS instead of creating a new one for CMEK.